Amara's mobile client talks to a Model Context Protocol (MCP) server over HTTP, and commuters lose signal in tunnels. Her code remembers the last event it received and reconnects with that marker, expecting the stream to continue where it broke off.

That technique is a resumable SSE stream, meaning reconnection via `Last-Event-ID`, and SEP-2575 ("Make MCP Stateless", Final, created 2025-06-18) removes it. Under this proposal a connection drop implicitly cancels the request. Resuming would also require the server to retain per-request state across connection failures, which contradicts the stateless-by-default design. Amara should delete the `Last-Event-ID` reconnection logic and treat a dropped request as cancelled. Work that needs durability or resumability MUST use the tasks primitive, which provides explicit mechanisms for fetching results after a drop.

The SEP preserves the design as accepted, so the current MCP specification decides present requirements.